Kenji, a backend developer in Osaka, notices that colleagues in other offices got newer models after an update while his sessions through Amazon Bedrock did not. Claude Code 2.1.354 changed Bedrock to stay on an older Opus and Sonnet in the EU, Japan and Australia while those regions have no 5.6 profile. To move all models to global profiles, Kenji can set:

```
ANTHROPIC_BEDROCK_REGION_PREFIX=global
```

Typing a full model ID works differently from relying on the default. On Bedrock, an ID such as `claude-opus-5-6` can go to the `global.` profile if the region has no profile for it. A developer who wants to stay in the region should map that ID to a regional profile in `modelOverrides`.